**Tools on Claude Models on Google Cloud (Anthropic managed)**

Claude Models on Google Cloud (Anthropic managed) is the Anthropic-run Claude API reached through a Google Cloud project. It makes these tools available with the Messages API: bash, text editor, code execution, computer use, browser use, memory, tool search, web search and web fetch. Web search and web fetch each support dynamic filtering, and web domain restrictions are also available. Three related items are in beta: the advisor tool, the browser and computer use SDK toolsets, and the memory tool helpers.